**Q: I'm new to this and trying to picture what Claude actually gets back when it searches with the AWS Web Search plugin. Is it just a list of links?**

No, a link is only one part of it. Every result returned by AWS Web Search, the Claude marketplace plugin built on Web Search on Amazon Bedrock AgentCore, contains four things:

- a title
- a URL
- a publication date
- an extract relevant to the query

According to the plugin's listing, results include these four items "so Claude can cite every claim." That statement about citation is the listing's own claim about what the result format allows.